**Q: I've been testing my MCP App in Claude Desktop and hit something odd. I clicked my link button, no confirmation dialog showed up, nothing opened, and I got an error result. I thought errors only came from users dismissing the dialog?**

Dismissal is one cause, but there is a second. On the web and in Claude Desktop, while an approval request is waiting, Claude can refuse an MCP App's `ui/open-link` request (the request to open a URL) without ever displaying the **Open external link** modal. The result then has `isError: true`, exactly as it does when a user dismisses the modal. Check whether an approval request was pending when you clicked, and avoid UI text that assumes the user saw and declined the dialog.